**The `write:plugins` scope**

`write:plugins` is the scope an Enterprise Admin API key carries to modify plugins through the Plugins API, part of Anthropic's Admin API. It is used to create, change, or delete a Claude Enterprise organization's plugins, to change their installation settings, and to change a plugin marketplace's settings. For the read endpoints, a Compliance Access Key with `read:compliance_org_data` is enough while the Compliance API is on.